Before his team ships the iPhone version of a sales-demo app with Zoom meetings inside it, a backend engineer is asked what the mobile code needs in order to authenticate with Zoom at startup. He does not write iOS code and wants a direct answer.

The Zoom plugin, a partner-built Claude plugin in the anthropics/knowledge-work-plugins GitHub repository, gives one in its native bridge notes for the Zoom Meeting SDK React Native wrapper. The iOS bridge, meaning the native code under the React Native layer, initializes `MobileRTC` together with the auth service. Authentication happens through `sdkAuth`, which is called with a JWT (JSON Web Token).

For his purposes, the credential that the iOS bridge uses is a JWT, and `sdkAuth` is the call that takes it. If the team needs to trace iOS startup, the two pieces to inspect are the `MobileRTC` initialization and the auth service.